**Mount paths under `/mnt/memory/` for self-hosted Managed Agents**

`/mnt/memory/` is the directory where `EnvironmentWorker`, the Python, TypeScript or Go SDK worker for self-hosted Claude Managed Agents environments, places memory stores. After claiming a work item whose session has stores attached, the worker downloads each store to its own mount path there and authenticates with the work item's per-session `secret`. The path comes from the store's name and cannot be set: a store named "User Preferences" lands in `/mnt/memory/user-preferences/`. Cloud sessions use the same path, and the session's system prompt describes it to the agent.